A software-spend tracking product is adding Claude as a data source. Some of its customers give staff Claude Enterprise seats, others build apps through a Claude Console organization, and the two-person team can afford to maintain one connector.

The Usage and Cost Analytics API (beta) fits, and the legacy Claude Enterprise report endpoints don't offer this reach. Its `/analytics/usage` and `/analytics/cost` endpoints under `/v1/organizations/` use the same parameters and response fields for both organization types. The credential is what varies: a Console Admin API key or another Admin API credential for Claude Console, and a key with the `read:analytics` scope for Claude Enterprise. Every request carries `anthropic-beta: analytics-usage-cost-2026-08-24` and `anthropic-version`.

Building here also lets the product show Claude Enterprise customers their usage and cost by claude.ai project and project tag, provided the customer's organization has access to project tags.